**Q: We've got a long customer list on a non-promptable offering on Claude Platform, and I'm dreading making a user profile for each one just to offer Enterprise Frontier Safeguards. Is there a lighter option?**

There is. For a non-promptable offering with Enterprise Frontier Safeguards (EFS) on Claude Platform, one user profile marked as non-promptable can cover all of the offering's end customers (your own customers), apart from those who must be eligible. That excluded group is the end customers who store their own safety data and review their own Safety Cases. Create a separate user profile for each of them. If two of your end customers fall in that group, you would have three user profiles: the shared one plus two separate ones. A restriction or ban on the shared profile affects every end customer it covers.